**`client.beta.messages.create()` and `container` in Skills requests**

`client.beta.messages.create()` is the method that a Messages request using Claude's Skills must call, according to the CLAUDE.md of the Skills cookbook in anthropics/claude-cookbooks. The call has to include the `container` parameter. The same file states that the code execution tool, identified as `code_execution_20250825`, is required. Its abbreviated form of a correct call is:

```python
response = client.beta.messages.create(container={...}, betas=[...])
```

Here `betas` is the per-request list of beta headers.